Access to a Claude Console account extends to whoever builds a tool that holds the account's Claude API key. A web-based IDE, cloud provider or CI/CD platform therefore has to earn trust through its reputation before the key is uploaded to it. Once a provider passes that test, the way the key is stored still matters. Code and configuration files are never the place for it. The form to use every time is an encrypted secret.